**Q: Mid-quote in Claude for Manufacturing, I figure I can just say "use this hourly rate for this one job" and it'll price with that. True?**

No. A rate typed outside step 10 of the `onboarding` skill, such as *"use X an hour for this quote"* during `quote-build`, is not used for that run and is not repeated back. The skill says the rate is not on file and offers the step 10 update, which records the rate with a name and a date and then prices every quote that follows. The plugin's `secret-config.md` gives the reason: a rate used ad hoc is nobody's recorded number, and the next quote would not have it.